The 4D Framework consists of four parts whose names start with D: Delegation, Description, Discernment, and Diligence. The Claude Academy course AI Fluency for students takes this framework and applies it to student life, so that learners can use all four Ds in their own interactions with AI.